**Q: The TypeScript Agent SDK types list `first_stream_post_ms`, but it's always undefined in my `query()` loop. Is my SDK version too old?**

Upgrading won't make it appear there. `first_stream_post_ms`, `first_stream_post_ack_ms` and `first_stream_post_wall_ms` are optional fields on the success arm of `SDKResultMessage`, the final message with `type: "result"`. They do require Agent SDK v0.3.260 or later, but the version isn't the only condition.

These three fields time the upload of the turn's first stream event. Claude Code records them only in sessions that it streams to claude.ai, such as cloud sessions, and the results that `query()` yields don't carry them. For latency in your own loop, look at other success-arm timings such as `ttft_stream_ms`, the milliseconds until the first `message_start` stream event, or `ttft_ms`, measured when the first complete assistant message arrives.